**Odd one: some of our Claude Tag API changes succeed, others fail with "this organization's compliance configuration does not let Claude Tag store anything new". We use a customer-managed encryption key. Related?**

It can be. That message belongs to the `403` code `compliance_configuration_restricted`, which has two causes in the Claude Tag API (beta, Claude Enterprise only).

With a customer-managed encryption key (CMEK), the API can refuse some requests, which fits your mix of successes and failures. The other cause is broader: a restricted compliance configuration, such as zero data retention, blocks every `POST`, even one that only clears a value.

Under CMEK, a request for a Claude Tag Bundle's repositories, plugins, credentials or domain entries can also return a `403` with no code, even on a read. Ask your Anthropic account team what your organization can change.